A cleanup script for a wedding-invitation app removed an uploaded set of typography instructions that a different team's thank-you-card app relied on. The two apps used different API keys, so the developer had assumed neither could touch the other's uploads.

Those uploads are custom Agent Skills on the Claude API: folders of instructions, scripts and resources for Claude. A custom Skill belongs to the whole workspace it was uploaded to. It is not tied to an end user, a conversation or a session. Any API key with access to that workspace can read, use and delete every custom Skill in it, which is why the script's key could remove the other team's Skill.

Separate keys into one shared workspace do not separate Skills. The fix is to give each app's Skills their own workspace and reach them only with keys scoped to that workspace.